**Where does the `harness_sha` value come from? I never typed it, but it appeared in my hill-climb `_state.json`.**

The eval runner put it there. In the `/claude-api hillclimb` loop, which reruns a fixed eval after each change to a Claude app, the runner writes `harness_sha` when it is invoked with `--approve-harness`. Nothing else writes that key, and you should never edit it by hand.

The harness files, such as the script that runs the eval and the one that grades it, are named in a neighboring key:

```json
"harness_paths": ["eval/run-eval.mjs", "eval/grade.mjs"]
```

Those two paths are an example; the list names your own harness files. Leave the value of `harness_sha` to the runner.